An engineering intern is told to write up a list of bracket alternatives for her plant. She asks what has to appear at the top of the document, before any individual design is listed.

She is filling in a variant manifest, the table of design variants that the `trade-study-report` skill consumes in Anthropic's claude-for-manufacturing plugin. Five header fields are required. `contract_version` is an integer. `site` names the plant the study belongs to, and even a hand-authored manifest carries it. `study_ref` ties the variants to a trade study. `parameters_varied` lists the parameters being changed. `variant_count_confirmed` is a boolean recording whether the engineer approved the number of variants before generation.

The contract's worked example fills them like this:

```yaml
contract_version: 4
site: Fairview
study_ref: TS-2026-014
parameters_varied:
  - { name: wall_thickness, unit: mm, range: [3.0, 5.0], step: 0.5 }
  - { name: rib_count, unit: count, range: [2, 4], step: 1 }
variant_count_confirmed: true
```